A brewery's production-planning agent needs a tool server that runs inside the company network, where its name resolves to a private address. The developer has already allowed the hostname and is hunting for an environment variable that marks it as internal.

A self-hosted Claude Managed Agents server has a second list for this: `mcp.private_hostnames`. It names the hostnames from `mcp.allowed_hostnames` (the MCP server hosts that the server can connect to) that can resolve to a private address. The internal host therefore belongs in both lists:

```yaml
mcp:
  allowed_hostnames:
    - tanks.internal.example.com
  private_hostnames:
    - tanks.internal.example.com
```

`mcp.private_hostnames` has no default and no environment variable; it is file only. With Docker Compose, edit `compose.config.yaml` and run `docker compose restart cma-server`. On Kubernetes, edit the `server.config` value of the server Helm chart, run the upgrade, and restart the servers.